MCP requests and responses carried by a Claude Enterprise MCP tunnel take their encryption key coverage from the Claude product that sends them. This rule is separate from the one for tunnel data such as tunnel names, CA certificates, and token names, which is divided between a customer-managed encryption key and Anthropic's key. For the requests and responses, the sending product's key coverage is what applies.